**Handling permission prompts when Claude Code runs from a script**

With no one present to answer a permission prompt, a scripted Claude Code run needs its tool decisions made in advance. One decision is which tools are approved up front; you list those, for example `"Read,Edit,Bash(git add *),Bash(git commit *)"`, after the `--allowedTools` flag. The other is what happens to calls outside the list that would normally ask. To have most of those refused, add `--permission-mode dontAsk`.